**Reading the outcome of a Claude Code plugin eval in a pipeline**

A passing suite, where all cases reach the score threshold and no other failure occurred, returns `0`. Several different problems share code `1`, so it doesn't always mean a low score: load errors, an untrusted plugin directory, and runs that ended on an API error return it too. A run that completed only partly returns `2`. Interruption gives `130` and termination gives `143`. These five values are the exit codes of `claude plugin eval`, available from v2.1.269.